**Briefing: Anthropic's benchmark results for the advisor tool, April 9, 2026**

Anthropic published its own evaluations of the advisor strategy, in which a smaller executor model runs a task and consults a larger advisor model for guidance. Opus 4.6 was the advisor in every advisor run.

**SWE-bench Multilingual.** Sonnet 4.6 with the advisor scored 2.7 percentage points higher than Sonnet 4.6 alone, and cost per agentic task fell by 11.9%. The two runs were configured differently: the solo run used adaptive thinking, while the advisor run used Anthropic's suggested system prompt for coding with thinking turned off. Both used high effort with bash and file editing tools. Scores were averaged over five trials of 300 problems across nine languages.

**BrowseComp and Terminal-Bench 2.0, Sonnet executor.** Adding the advisor improved Sonnet 4.6's scores on both benchmarks at a lower cost per task than Sonnet 4.6 alone. Thinking was off in all of these runs, and Sonnet 4.6 ran at medium effort.

**BrowseComp, Haiku executor.** Haiku 4.5 scored 19.7% solo and 41.2% with the advisor, more than double. The evaluation covered 1,266 problems with one attempt each, thinking off, using web search and web fetch tools.

**Haiku with advisor against Sonnet solo.** Haiku 4.5 with the advisor trailed Sonnet 4.6 solo by 29% in score and cost 85% less per task. The advisor did add cost compared with Haiku 4.5 alone. Anthropic's view is that the pairing is a strong option for high-volume tasks that require a balance of intelligence and cost.